**Creating an MCP tunnel gave me different wording than my teammate saw. She got "Limit of 10 tunnels reached", and I got "This organization already has the maximum number of tunnels it may create". Separate problems?**

Treat them alike, because both claude.ai messages have the same fix in Claude Enterprise. You have two choices. One is to remove a tunnel that you don't use, working with the person who runs its tunnel stack. The other is to ask your Anthropic account team about the limit.

Choose the tunnel to remove with care. Removal archives the tunnel, and archiving is permanent, so you can't park a tunnel this way and bring it back later. If every existing tunnel is still in use, talk to the account team.